Productivity metrics for each Claude Code user, together with an estimate of what that user's activity cost, can help a team lead review how the tool is being used. Both kinds of per-user data come from the Claude Code Analytics API. When the question is purely about per-user cost, the cost endpoint of the beta Usage and Cost Analytics API also answers it through the parameters `products[]=claude_code&group_by[]=actor`.